**Design note: limits for two Claude API workloads**

We run an unattended batch agent and an interactive assistant. They need different limits, because the right limit counts whatever the problem is: seconds when a user waits, tokens when replies run long.

**Unattended agent.** We will use a task budget, a Claude Platform feature suited to loops nobody is watching. All requests in the loop spend from one token allowance, and the model sees the remainder fall. We will set it above what healthy tasks use, since an overly tight budget can make the model quit early or reduce the scope of the work. We do not treat it as a deadline, because its effect on seconds is only indirect.

**Interactive assistant.** Here a person is waiting, so we will tell the model that time matters and show it the elapsed time. Both prompt changes are aimed at the typical task, so we expect to look for movement in ordinary tasks and not just in the tail.

The clock will go out as a new message, in the form of a mid-conversation system message if our model accepts one. The fallback is the in-message form, placed at the end of the newest user message, with older clocks left as they were sent.

**Forecasting.** Anthropic's measured effect for these prompt changes holds for the placement it measured. Should ours turn out different, we will not quote those figures and will rely on our own timings and eval.